A retry written in application code is one of the fallback options on Claude Platform, alongside server-side fallback and client-side fallback through SDK middleware. The developer's own code detects the refusal, which is a declined request, and sends that request to a different model. For fast mode requests, deleting `speed` from the retry makes it run at standard speed. Keep `speed` only where you have fast mode on the fallback model, together with any beta that it needs.